Before writing any application code, Siddharth Nel wants to check from a terminal what his support-triage agent has been saving and changing in its memory store. A single curl request to the Claude API's beta List Memory Versions endpoint does it:

```bash
curl https://api.anthropic.com/v1/memory_stores/$MEMORY_STORE_ID/memory_versions \
    -H 'anthropic-version: 2026-10-21' \
    -H 'anthropic-beta: agent-memory-2026-07-22' \
    -H "Authorization: Bearer $ANTHROPIC_API_KEY"
```

`$MEMORY_STORE_ID` holds the store's `memstore_...` ID. Three headers go with the call: `anthropic-version` set to `2026-10-21`, `anthropic-beta` set to `agent-memory-2026-07-22`, and `Authorization` carrying his API key as a Bearer token. The endpoint also accepts an optional `anthropic-workspace-id` header, which this call leaves out. The response lists memory versions, the records of each change made to a memory in that store.